# How to show waiting Claude Code sessions in a status bar

Claude Code runs background sessions that you manage from agent view (`claude agents`, in research preview). To surface them in a status bar, a scheduler, or another Claude session that supervises background work, use `claude agents --json`. It is the supported way to read session state from outside Claude Code.

**1. Know what the plain command returns.** `claude agents --json` prints a JSON array and exits. The array holds every session with a running process, plus background sessions in the `working` or `blocked` state that have no running process. If `~/.claude` is shared between several machines or containers, a running session can be missing.

**2. Poll with `--all`.** This flag adds completed background sessions, so a session stays listed after its process exits. Add `--cwd <path>` to keep only the sessions started under one directory.

**3. Read `state`, `status` and `waitingFor`.**

```bash
claude agents --json --all --cwd ~/code/shop \
  | jq -r '.[] | select(.state == "blocked")
           | "\(.id): \(.waitingFor // "needs attention")"'
```

**4. Alert on `blocked` only.** That value always means the session needs something from you before it can continue: an answer to its question, a permission or sandbox decision, an error only you can clear such as an expired login, or its first prompt if you started it without one. A session that finished its turn and awaits your next instruction reads `done`.

**5. Expect `waitingFor` to be absent sometimes.** The field appears when `status` is `waiting`, which is why the filter has a fallback. Its values are `permission prompt` for an approval, `input needed` for a question from Claude or an MCP server's input request, `sandbox request`, `worker request`, and `dialog open`.